**The `meeting:write` scope**

`meeting:write` is the scope that the Meeting Automation guide in the partner-built Zoom plugin for Claude lists as a prerequisite for automating meetings through the Zoom REST API. It is one of two prerequisites. The other is the app itself, which the guide says can be either a Server-to-Server OAuth app or an OAuth app. The guide's API requests then carry an access token in an `Authorization: Bearer` header.